Three example headers illustrate the beta header cleanup in `/claude-api migrate`, the `claude-api` Agent Skill subcommand that updates code for a newer Claude model:

```text
effort-2025-11-24
fine-grained-tool-streaming-2025-05-14
interleaved-thinking-2025-05-14
```

Removal is conditional on the target: a beta header is dropped when the model being migrated to doesn't require it. These three are examples and not a complete list.